**Buttons that carry their full context**

A chat button reading "Send email" is too generic for the Claude Agent SDK's email-agent demo (anthropics/claude-agent-sdk-demos). A better one reads "Send payment reminder to ACME Corp for Invoice #2024-001" and is described as "Invoice #2024-001 ($5,000) is 15 days past due". The agent supplies that text as a label and a description when it fills in an action template with concrete parameters. The object that it creates is an action instance, and the Actions Specification (v2) names the practice "very specific instances".